**`rbac_group_ids` on Create Invite**

`rbac_group_ids` is an optional body parameter of the Claude API's `POST /v1/organizations/invites` endpoint. It is an array of strings holding at most 100 RBAC group IDs, which are assigned to the user when the invite is accepted. A non-empty array is accepted only for a Claude Enterprise organization with RBAC groups, and it requires the key to carry the `write:rbac_groups` scope. In this body, the group ID is a placeholder:

```json
{
  "email": "user@example.com",
  "role": "user",
  "rbac_group_ids": ["<rbac group id>"]
}
```